**Q: Does `UpdateWebhook` let me regenerate a webhook's signing secret on Claude Platform on AWS? And what else is in the webhook permission set?**

Regenerating the secret needs its own IAM action, `RotateWebhookSecret`. The full set in the `aws-external-anthropic` namespace has six entries:

```text
CreateWebhook        POST   /v1/webhooks
ListWebhooks         GET    /v1/webhooks
GetWebhook           GET    /v1/webhooks/{id}
UpdateWebhook        POST   /v1/webhooks/{id}
DeleteWebhook        DELETE /v1/webhooks/{id}
RotateWebhookSecret  POST   /v1/webhooks/{id}/regenerate_signing_secret
```

A role that edits webhooks and also rotates their secrets needs both `aws-external-anthropic:UpdateWebhook` and `aws-external-anthropic:RotateWebhookSecret`. A role that only inspects webhooks needs `GetWebhook` and `ListWebhooks`.